A Sign in with Claude app (beta) that also offers Linked billing is tested and published by following the Linked billing process, not the standard sign-in publishing steps. The sign-in rules aren't replaced by that process; they go on applying to the app. Linked billing is available only to confidential clients, meaning apps with a back end that authenticates with a client secret or a signed JWT.